**We've bought credits for our Claude Console account. Can we now put the Claude API into the product that we sell to customers?**

Yes. After usage credits have been purchased for your Claude Console account, you're ready to use the Claude API in your commercial application. Usage credits are the prepaid funds on your organization's balance, and buying them is the step that comes between creating the organization and using the API. If your product turns out to need custom rate limits, monthly invoicing, or hands-on support, contact Anthropic for further information about those.